**The exception chain and the SDKs that use it**

An exception chain is a sequence of handlers around a Claude API call, running from the most specific subclass at the top to the base class at the bottom. Six Anthropic SDKs follow this shape: Python, TypeScript, Ruby, Java, C# and PHP. Go and Rust do not. A Java chain, using classes from `com.anthropic.errors`, looks like this:

```java
try {
    // Claude API call
} catch (NotFoundException e) {
    // 404
} catch (RateLimitException e) {
    // 429
} catch (AnthropicServiceException e) {
    // base class, last
}
```